**Q: It's July 27 and my sales look about a fifth lower than June. I assume comparing this month so far with all of last month is a fair check?**

A: It isn't, according to the gotchas file for the report-builder skill in Anthropic's Small Business plugin. Setting month-to-date sales against a full prior month creates a false drop, and the file says owners have made staffing decisions off this mistake. Its bad example reads:

```
Sales — USD 21,400, down 19% vs. June
```

The honest version labels the figure as month-to-date and compares it with the prior month through the same day:

```
Sales — USD 21,400 month-to-date through Jul 27
        (June through the 27th: USD 19,800, up 8%)
```

The data is unchanged and the conclusion is the opposite.